**Worked Example: A Cold Email Rewritten Under the Slop Test**

The Slop Test, a reference file of the outreach-composer skill in Anthropic's small-business plugin, contains a before-and-after rewrite with made-up people and companies. Ray Okonkwo of Okonkwo Mechanical writes to Dana at Ridgeline Property Group.

The first version fails every check. It begins, "I hope this email finds you well! I wanted to reach out because I came across Ridgeline Property Group." The first two phrases are on the test's list of eight banned openers, and the third follows the listed "I came across your company and." The other five are "I hope you're doing well," "I've been following your work," "Quick question for you," "I'll keep this brief" and "I know you're busy, so." The recommended opening is the specific reason for writing.

The draft also uses "reach out," "solutions" and "leverage." The test bans the first with "circle back" and "touch base" as corporate register, and the others with "utilize" because nobody says them aloud. "Synergy," "align," "unlock" and "excited to" are banned as well.

The rewrite is less than half as long:

```
Hi Dana,

Saw you filed for the Kellogg Street building. Congratulations.

Straight answer on why I'm writing: we cover six other property managers in
the area on single service plans across all their buildings. Usually works out
cheaper than per-building contracts.

Worth 10 minutes Thursday?

Thanks, Ray
```

A real fact now opens the email, and the credentials have become a concrete claim about comparable customers. The banned phrases are gone. There is exactly one small ask, as the test requires, because a specific request gets a useful yes or no where a vague one gets a vague non-response. The greeting, the sign-off, "straight answer" and the sentence length are Ray's own.